**onMeetingStatusChanged in the Zoom plugin's raw recording code**

`onMeetingStatusChanged` is the C++ function where the Zoom plugin's meeting-bots guide starts raw recording with the Zoom Meeting SDK. It returns immediately unless the status is `MEETING_STATUS_INMEETING`. It then obtains the recording controller, checks permission and starts recording, throwing a distinct error when any of those three steps fails. The function opens as follows:

```cpp
void onMeetingStatusChanged(MeetingStatus status, int iResult) {
    if (status != MEETING_STATUS_INMEETING) return;

    auto* recordCtrl = m_meetingService->GetMeetingRecordingController();
    if (!recordCtrl) {
        throw std::runtime_error("recording_controller_unavailable");
    }

    if (recordCtrl->CanStartRawRecording() != SDKERR_SUCCESS) {
        throw std::runtime_error("raw_recording_not_permitted");
    }

    SDKError err = recordCtrl->StartRawRecording();
    if (err != SDKERR_SUCCESS) {
        throw std::runtime_error("start_raw_recording_failed");
    }
```